The Fable usage-credits consent prompt in Claude Code is one of the dialogs that can expire in a Remote Control session, where a local session is driven from claude.ai/code or the Claude mobile app. Left unanswered, it can close at the deadline governed by the `dialogExpiry` setting. When that happens, Claude Code ends the turn and does not send the request.